**Glossary: five phrases from Ramp CTO Rahul Sengottuvelu on agents**

Sengottuvelu used these expressions while talking with Boris Cherny of Anthropic in an Office Hours conversation about how Ramp works with agents.

**"iPhone experience."** The default Ramp aims for: a person opens the tool, sees a text box and says what needs to get done. He linked it to wanting to talk to an agent the way he talks to a coworker.

**"Declarative."** His requirement for prompts. Ramp does not want people instructing the agent to work in a certain way; it wants requests like "fix this bug," "implement this feature" or "help this person out."

**"Correct trace."** The sequence of steps an agent ought to take, such as querying one source first, then querying others and reading the code in particular repos. With that sequence in mind, he said, a team can shape the agent's actual trace purely through prompts, tools and skills. If it does not work right now, his advice was to "just ship it and wait," on the belief that model capabilities are increasing exponentially and will get there.

**"Layers of defense."** Safeguards placed at various levels of Ramp's stack. Ramp had implemented a lot of them, he said, and their number is part of what allows faster movement and greater agency and access for agents. At each part of the stack the model gets what it needs and nothing more.

**"Culture of experimentation."** His explanation for why engineers feel able to break bottlenecks. An attempt that does not pan out is acceptable. Engineers have had free access to all the tools, and Ramp prefers not to set token or tool budgets or to dictate which tool people use.